A marketing administrator, Leila, keeps getting the same question from staff: "Whose fonts and colors will my slides come out in?" Some people have their own preferences set in Claude, and others have never touched a setting.

Claude Slides builds a deck in a brand's fonts and colors when a design system is set up in Claude. Which design system applies follows a fixed order:

1. The person's own default, if they've set one.
2. Otherwise the organization's default, unless the person has turned that off for themselves.
3. If there's no default at all, Claude asks which design system to use.

So an employee with a personal default gets that one even when the organization has its own, and a new hire who has changed nothing gets the organization's default if it has one.